Test fixtures for a museum audio-guide site need a realistic stand-in for Claude's login server. The developer has to know what comes back when the back end submits sign-in values directly and the call succeeds.

That submission is a pushed authorization request (PAR) to `https://auth.claude.com/v1/oauth/par`, part of signing in with Claude, a beta service. On success, `auth.claude.com` answers with HTTP 201 and a JSON body like this:

```json
{
  "request_uri": "urn:ietf:params:oauth:request_uri:EXAMPLE",
  "expires_in": 600
}
```

The stub should therefore return status 201 with both fields. The `request_uri` is what the browser later carries, next to the client ID, in place of the full set of values. It is valid for 600 seconds, or ten minutes, as `expires_in` reports. The back end makes a new pushed request on each click of the sign-in button.